**When a `CLAUDE.md` on the runner is ignored**

A `CLAUDE.md` or rules file in the runner image, or in the repository checkout on the runner, is skipped entirely by one kind of Claude Code session in self-hosted environments, the Team and Enterprise public beta for running cloud sessions on your own infrastructure. Instructions reach that session only through the instruction files on the repository's default branch, which is where to put them. The session type with this behavior is PR Steward.